`config.json` is the settings file read by the Windows Video SDK session join example in the partner-built Zoom plugin for Claude. It has four keys: `jwt`, the JWT token used to join the Zoom Video SDK session; `session_name`; `password`; and `user_name`. The example file appears below, and its values are sample placeholders, including a truncated token and an empty password.

```json
{
  "jwt": "eyJhbGciOiJIUzI1NiIsInR5cCI6IkpXVCJ9...",
  "session_name": "my-session",
  "password": "",
  "user_name": "Bot"
}
```